**Generate Diagnostic Report in Claude Desktop on 3P**

Generate Diagnostic Report is a menu command in Claude Desktop on third-party (3P), the standard Claude Desktop app running with a managed configuration that activates third-party inference mode. It sits under **Help → Troubleshooting → Generate Diagnostic Report**, and clicking **Export to file** saves the report as a `.zip` file. When installation or setup fails, an administrator can generate this report for their Anthropic representative. The other option is to find the symptom in the Claude Desktop on 3P troubleshooting guides.